To have AI analyze an email and return a result in a defined shape, a listener in Anthropic's Email Agent Demo supplies three things. It writes a `prompt`, picks a `model` from `"haiku"`, `"sonnet"` or `"opus"`, and describes the expected object in a `schema` with `type: "object"`, `properties` and `required`. These are passed together to `context.callAgent<ResultType>()`, a `ListenerContext` method.